**A valid credential ID paired with the wrong Bundle**

Consider a call to the Claude Tag API (beta, Claude Enterprise only) whose path combines one Bundle's ID with an `apc_` credential ID that this Bundle doesn't hold. The ID is valid, so the status is `404`. Domain entry IDs (`apr_`) behave alike, as do valid channel or workspace IDs that match nothing in the caller's organization. The outcome differs when the value isn't a valid identifier of the expected kind in the first place: that request is rejected with `400`.